To remember which picture went with which test case, the author of a bird-identification app on the Claude API pastes strings like `/home/sam/evals/heron.png` into a notes column. The strings break on any other machine and say nothing about the file type.

Eval data in the `/claude-api hillclimb` workflow has a defined shape for this. Each artifact is an object in an `attachments` list, with a `kind` (such as `pdf`, `html`, `image`, `svg`, `json`, `text` or `file`), a `ref` path and an optional `alt` description:

```json
"attachments": [{"kind":"image","ref":"baseline/inputs/case_8.png","alt":"heron at dusk"}]
```

Input files go on the case's `results.jsonl` row, and outputs go on the trace turn that produced them. The `ref` stays relative to the flow root, the directory holding `baseline/` and the later variant directories. That holds for both reports: the full viewer renders attachments, while with the lite report people open the referenced files directly.